# Turn-taking in Claude voice mode

A spoken conversation depends on knowing whose turn it is. Claude's voice mode, a beta feature on all plans for Claude Mobile, Claude Desktop, and the web, handles this in two ways. In hands-free mode, the default, Claude listens continuously and responds to natural pauses in speech. In push-to-talk mode, the user holds a button while speaking and releases it when done.

The surroundings decide which mode fits. Hands-free mode works best in a quiet space where Claude can detect only one voice. In a noisy or crowded environment, push-to-talk is the mode to switch to.

The user needs no special delivery. Claude is designed to follow natural speech patterns, so slow speech and artificial pauses are unnecessary. One adjustment can help with complex requests: a multi-part question can be asked one part at a time rather than all at once.

Interruptions can come from either side. When Claude is going in the wrong direction, the user simply starts talking, and Claude stops and listens. When Claude is the one that keeps interrupting, there are three remedies. The user can pause less between thoughts, switch to push-to-talk for more control over when Claude listens, or move to a quieter place, since background noise can sometimes cause false interruptions.

A person rehearsing interview answers alone in a quiet room is well suited to hands-free mode. If other people come in and start talking nearby, Claude may hear more than one voice, and push-to-talk becomes the better choice.